The typing rules in the CLAUDE.md guide of anthropics/anthropic-sdk-python ask for precise types. `Any`, `object` and `cast(Any, ...)` are avoided unless absolutely necessary, and an accepted shape is described with a Protocol. Every TypeVar gets a `bound=` unless it is meant to be fully generic, like `_T`. A suppression names its rule and has an obvious reason:

```python
# pyright: ignore[reportX]
```

File-wide pyright pragmas are not to be added.